A platform administrator at a travel startup breaks her Claude API usage down by where inference ran. Some rows say `"us"` although the code behind them never set a location, and others say `"not_available"`.

Both results are expected in the legacy Messages usage report, `GET /v1/organizations/usage_report/messages`. When grouped by `inference_geo`, the field is `"global"`, `"us"` or `"not_available"`. It matches the request's `inference_geo` parameter if that was set, and otherwise the workspace's `default_inference_geo`, which explains her first set of rows. Models that do not support specifying `inference_geo` are reported as `"not_available"`.

The same value selects those models in the filter:

```bash
curl -G https://api.anthropic.com/v1/organizations/usage_report/messages \
    -H 'anthropic-version: 2026-10-21' \
    -H "Authorization: Bearer $ANTHROPIC_API_KEY" \
    -d 'starting_at=2025-08-01T00:00:00Z' \
    -d 'inference_geos[]=not_available'
```

The recommended endpoint for new integrations is `GET /v1/organizations/analytics/usage`.